**Q: Claude Code Action already defaults to auto permission mode, doesn't it? So why do the repo's own workflows still pass the flag?**

It does, with exceptions. The logic in `src/modes/permission-mode.ts` of anthropics/claude-code-action starts sessions in auto mode by default, except with `allowed_non_write_users`, `allowed_bots`, a custom `ANTHROPIC_BASE_URL`, `path_to_claude_code_executable`, or a `settings` input that sets a base URL, sets another mode, or is a file path.

The repository's workflows pass `--permission-mode auto` explicitly anyway, for two reasons given in its CLAUDE.md. The hardening check in `.github/workflows/workflow-hardening.yml` can then see the flag, and a later change to the default can't weaken those workflows.